Examples show a support assistant what good replies look like, and Anthropic advises also spelling out in the prompt what the assistant should and should not do with customers. A developer building on the Claude API can look to the company's support policies or brand guardrails for that material. In Anthropic's Acme Insurance example, written in Python, these instructions form five numbered rules introduced by the line "Please adhere to the following guardrails:". The constant that holds them is `ADDITIONAL_GUARDRAILS`.